**Should I put my whole genomics analysis plan into one giant prompt for Claude so it does everything in a single pass?**

An incremental build works better. Begin with exploratory data analysis and visualization, review the patterns that show up, and only then go deeper into specific pathways. Each review is a checkpoint where you can steer Claude toward the most interesting findings, which trying to do everything at once doesn't allow. With adult and pediatric liver data, for instance, you could first request a heatmap and pathway enrichment, look over the results, and then ask Claude to concentrate on the extracellular matrix and its remodeling in the pediatric liver.